A redirect that still carries the old internal identifier, such as `https://sso.example.corp:8443`, ends the sign-in once split metadata has changed `issuer` to a tunnel hostname. Split metadata is the approach for MCP tunnels in Claude Enterprise that edits the OAuth metadata documents. Claude refuses the sign-in unless the identifier in the post-sign-in redirect, if there is one, equals the new `issuer` exactly. That identifier is the `iss` value from RFC 9207.